Uninstalling the Claude app from a Slack workspace, which a Slack admin does, deletes the data Claude Tag stores on Anthropic's side the same way disconnecting the workspace does, plus the app's installation credential for that workspace. Claude stops responding. Bundles stay, and so do routines that members set up in one-to-one direct messages. Enterprise Grid has an exception: if the Grid is connected to Claude and an org-wide installation also includes the workspace, the data might not be deleted, and Claude keeps responding.